**With the Managed Agents tool runner in Python, who handles a custom tool call that needs approval: my code or the runner?**

The work is split. Your event loop sends the confirmation, and the session tool runner (`client.beta.sessions.events.tool_runner`) executes the tool. The runner never sends confirmations in Claude Managed Agents, so the branch in your async loop that handles `evaluated_permission == "ask"` has to cover `agent.custom_tool_use` events as well as `agent.tool_use` and `agent.mcp_tool_use`:

```python
if event.type in ("agent.tool_use", "agent.mcp_tool_use", "agent.custom_tool_use") and event.evaluated_permission == "ask":
    ...  # decide, then send the confirmation
```

Inside that branch, make the allow or deny decision and send it. Don't call the tool function from your loop, since running it belongs to the runner.